**Update Bundle Credential (Claude Tag)**

Update Bundle Credential, in the Claude Tag beta organization API, changes one credential of a Bundle.

```
POST /v1/organizations/claude_tag/bundles/{bundle_id}/credentials/{credential_id}
```

The credential keeps its identifier, and a field left out is unchanged. If any field is refused, no field is stored. The request must include the secret if the update lets the credential match requests that it did not match before, or if it changes a setting in `auth`. A credential whose `read_only` is true is changed in claude.ai.